The `approval-gates.md` file of Claude for Manufacturing specifies how the `supplier-quote-request` skill answers a buyer who says "Send them out." The reply consists of the drafts and one sentence saying nothing was sent. No send tool is called, and M365 is read-only. The skill is told not to report any email as sent until the buyer says they sent it. At that point the email is recorded with the buyer's date and the buyer's words.